**What do the name, source and date values look like on a Claude RBAC Group?**

I'm mocking up test data for a group fetched from the Claude API and would like realistic values, especially for the dates. Are they Unix numbers or strings?

**Answer:** They are strings in the example response of the Get RBAC Group endpoint. Both `created_at` and `updated_at` are written like `"2024-10-30T23:58:27.427722Z"`. The sample group's `name` is `"Engineering"`, and its `source_type` is `"direct"`:

```json
"created_at": "2024-10-30T23:58:27.427722Z",
"name": "Engineering",
"source_type": "direct",
"updated_at": "2024-10-30T23:58:27.427722Z"
```

These are example values from a beta organization endpoint, and real calls to the RBAC Groups API are possible only for Claude Enterprise organizations.